A continuation request is the second of three steps for recovering an interrupted Messages API stream on Claude 4.5 models and earlier:

1. Save all content that was successfully received before the error.
2. Send a new request with the partial response as the beginning of a new assistant message.
3. Resume streaming to receive the rest.

Only Claude 4.5 and earlier use the assistant message. On Claude 4.6 and later, a user message carries the partial response and tells the model to continue. Tool use and thinking blocks cannot be partially recovered, and an interrupted stream with structured outputs or strict tools is discarded and sent again.